**What "Build an agent that thinks across tool calls" produces**

The example titled "Build an agent that thinks across tool calls" comes from Anthropic and results in a small inventory agent on Claude Platform. It combines tool use with thinking, the feature that lets Claude reason through a problem before it answers. The agent demonstrates two behaviors. Between one tool call and the following one, Claude reasons. And when the conversation moves on to a new turn, that reasoning is kept.